Amazon Bedrock and Amazon Bedrock (bedrock-runtime) each list one API for Anthropic's SDK tool runner: the Messages API, in beta, for all models. The tool runner is the helper that runs a developer's tools when Claude calls them and manages conversation state. Claude Platform on AWS has broader coverage. It lists two APIs for the tool runner, the Messages API and Managed Agents, and both are in beta for all models.